The Company Header opens the Equity Research Tear Sheet in the S&P Global tear-sheet skill (GitHub repository anthropics/financial-services). It is a compact key-value block rendered as a two-column borderless table, following the skill's global style config. The left column carries the ticker with its exchange, the sector / industry and the HQ. The right column carries stock price, 52-week range, market cap, EV (enterprise value), shares outstanding and beta.